**Mentoring Note: Bringing Earlier Claude Science Work into a New Team**

To a new lab member,

You mentioned that your laptop has projects from the standalone Claude Science desktop app, made under a different account, and that you'd like them in our Team organization in Claude. Here is what to expect.

Adding work from another account or organization used on the same computer is possible at claude.ai/move-claude-science, though not guaranteed. Some organizations' work can't be added to another. You may also be unable to add work from a Team or Enterprise organization that you've left or that you use with a different login. Whatever you add will follow our organization's settings, so make sure you're allowed to move it.

Three things stay behind when work crosses accounts or organizations: memories about you, websites you allowed, and skills you published. To add your memories, sign in to the account and organization you used them with. Allowed websites can be added that way too on Pro, Max, or Ultra.

Once your projects are in, Team and Enterprise plans let you share a moved project or a new analysis, so the rest of us can explore the results and pick up where you left off. If you have a pipeline worth reusing, bundle it as a plugin that teammates run on their own data. Our admin may need to turn these features on, and they may not be available to every organization.

One default to know about: the Reviewer, which checks Claude's work in Claude Science, runs only on demand unless you turn on auto-review. The on-demand default helps you manage your usage.